# Five mistaken beliefs about image size checks in the Claude API

An image content block in a Messages request can include `"transformations": { "oversized_image": "error" }`, which makes the API reject the request when that image would otherwise be resized. Several wrong assumptions surround this setting and the checks next to it.

**"One marked image makes the whole request strict."** The setting belongs to a single block. A marked screenshot and an unmarked logo can travel together, and the logo is still resized automatically, since an omitted field means `"downsize"`.

**"`error` means the image is left completely untouched."** Only resizing is affected. The image is still padded, which discards nothing, and format conversion and orientation correction happen as usual.

**"`downsize` lets a huge image through, because it will be shrunk anyway."** The hard limits are independent rejections: 8,000 px on the longest side, plus a stricter limit per image when a request carries many images. No value of `oversized_image` lifts them.

**"The field can pin the size of PDF pages."** A `document` block does not accept `transformations`. PDF pages become images on the server, at dimensions the caller has no say over. The field is valid on an image block nested in a document's content, where it works as it does anywhere else.

**"A successful token count proves the image is acceptable."** The Token counting endpoint derives its estimate from width and height without fully processing the file. Passing it says nothing final about the Messages API's request limits, and the real request may still be rejected.